**A screenshot arrives in a text-only conversation**

A user who has typed for twenty turns attaches a screenshot. If the app uses message threads on the Claude API (beta header `message-threads-2026-08-12`) and sends only new messages, that turn can fail, because the stored conversation may be unable to take its first image. Continuing also fails after a response with a `compaction` block, or when the new messages include such a block with a summary. The error is a 404 with the code `thread_not_found`.